# Design note: keeping a record of invites created through the Claude API

**Context.** An onboarding tool adds new hires by posting a JSON body with the person's `email` and `role` to the Claude API's Create Invite endpoint, `https://api.anthropic.com/v1/organizations/invites`. The team wants a table showing who was invited, by whom, and until when. Every column can come from the invite object that the call returns.

**Key.** Use the invite's `id`, a string such as `invite_015gWxCN9Hfg2QhZwTK7Mdeu`. The `type` field is always `"invite"` on these objects, so it is useful as a check but needs no column.

**Dates.** Parse the timestamps as RFC 3339 datetime strings. Creation time arrives in a form like `"invited_at": "2024-10-30T23:58:27.427722Z"`, and expiry like `"expires_at": "2024-11-20T23:58:27.427722Z"`. The `accepted_at` column must allow null.

**Sender.** `created_by` is an object whose shape depends on its own `type`. An invite sent by a User looks like this:

```json
{"type": "user_actor", "user_id": "user_01WxYzAbCdEfGhJkMnPqRsTu"}
```

Other senders carry different keys:

| `type` | Identifying field |
|---|---|
| `user_actor` | `user_id` |
| `service_account_actor` | `service_account_id` |
| `admin_api_key_actor` | `admin_api_key_id` |
| `api_actor` | `api_key_id` |
| `anthropic_actor` | none, since `email_address` is always null |

**Decision.** Store the sender as two nullable columns, actor type and actor ID. Both stay empty when `created_by` is null, which happens if the sender isn't recorded, and the ID stays empty for Anthropic staff, who aren't named.